**An eligibility caveat that depends on the model**

Model choice affects one of three facts about direct prompting on Claude Platform. Availability is not the one, since no Claude model is excluded. HIPAA readiness is not the one either, because its status is eligible with no attached note. Zero data retention is where the model matters: the status is eligible, subject to restrictions for Covered Models. All three statements describe requests to `/v1/messages`, the endpoint of the Claude Messages API.